Forty modules in a hospital-shift planning app import `httpx`, and several hand the Claude client a custom transport, an authentication flow or an event hook. The maintainer wants to know whether upgrading means touching each file.

The `anthropic` Python SDK 1.x moved its HTTP layer from `httpx` to `httpx2`, the maintained fork, and a project can follow in two ways. The first is to edit imports so that every `httpx` object passed to or received from the SDK, including transports, auth flows and event hooks, comes from `httpx2`. The second is one call at the top of an application entry point:

```python
import httpx2
httpx2.alias_httpx()
```

Picking between them is the project owner's decision. `httpx` code unrelated to the SDK can stay as it is, and code that imports `httpx2` should declare `httpx2>=2.0`.